**Q: MCP app carousel, but the search returns one result. What should the widget do?**

Switch layouts based on the item count. The widget-templates reference in the `build-mcp-app` skill, which ships in the mcp-server-dev plugin of anthropics/claude-plugins-official, lists this among carousel patterns that tested well. When `items.length === 1`, the widget shows a detail/PDP layout for that single item. When there is more than one item, it shows the carousel, a horizontal scroll rail of cards. The reference says to handle this fork in the widget's JavaScript and to keep the tool schema flat.